**`types`, `order`, and `limit` in a sync check (Python)**

The `types`, `order="desc"`, and `limit=1` arguments of `client.beta.sessions.events.list` make a sync check against a self-hosted Claude Managed Agents server. Repeat the call until it returns the preview event `session.files_synced` instead of the last tool result. The Python SDK has no type for that event.

```python
client = Anthropic()
session_id = os.environ["SESSION_ID"]
betas = ["managed-agents-2026-04-01", "self-hosted-files-2026-12-09"]
event_types: list = ["user.tool_result", "session.files_synced"]

for _ in range(60):
    events = client.beta.sessions.events.list(
        session_id, types=event_types, order="desc", limit=1, betas=betas
    )
    if events.data and events.data[0].type == "session.files_synced":
        break
    time.sleep(5)
```